At a community theater that operates as a nonprofit, the office manager, Dev, is also the person who looks after the organization's Claude settings. The executive director has two requests for him: an explanation on paper of how Claude handles data, and a short set of rules for how staff use AI.

Both requests match one Anthropic webinar, "Claude for Nonprofits: An Admin's Guide to Data Handling and AI Policy." It is meant for the admin in charge of a nonprofit's Claude settings, which is Dev's role. It offers the data answers in writing, plus a one-page AI use policy.

Dev does not need to wait for a scheduled date, because the webinar is available on demand. It is listed at claude.com/resources/nonprofit, tagged with Claude for Nonprofits and Claude Enterprise.